**`MaxConcurrentCalls` in the Anthropic Go SDK**

`MaxConcurrentCalls` is a setting that version 2.17.0 of the Anthropic Go SDK (anthropic-sdk-go), released on 2026-12-01, added to two components: the session tool runner and the environment worker. It controls whether the calls of different session threads overlap. A value above 1 makes those calls run concurrently, and a negative value does the same with no limit. The default behavior did not change in that release, so calls still run one at a time unless the setting is changed.